**Prompt injection, defined for browser use**

Prompt injection means text placed in content Claude reads in order to manipulate what it does. It is a risk of the browser use tool (`browser_toolset_20260801`) because Claude reads and acts on the open web, where any page can hold such text. The Claude models that support the tool, `claude-opus-5-5` and `claude-sonnet-5-5` among them, sometimes follow instructions found in a page even when those conflict with yours. Isolating Claude from sensitive data and sensitive actions limits how far an injection can reach.